A `400` error that appears when you save an agent with web tools, or start a session with one, on a self-hosted Claude Managed Agents server can mean that agent and server disagree about web access. Read the message to its end, since that is where the reason is given. The error persists until the two sides match. You can adjust the agent's definition or adjust the server-side configuration it is checked against, which is called `web_tools`.